The Claude Code HIPAA settings example README lists four checks to run on one managed computer after deploying its files, and again after every edit. First, confirm the settings loaded. Second, ask Claude to run this command, which should fail:

```
curl https://example.com
```

Third, ask Claude to run the following with the organization's Git host in place of the placeholder. It should get an HTTP response, because that host is in `sandbox.network.allowedDomains`:

```
curl -I https://github.example.com
```

Fourth, confirm that the organization's collector receives Claude Code events and that the `prompt` attribute of `user_prompt` events reads `<REDACTED>`.